**Code review: two history changes in a Python agent on Claude Fable 5.2**

This pull request addresses preserved thinking, the Claude API check that invalidates a `thinking` block when anything before it in the conversation changes. The project has no eval yet. Here is the application code being removed:

```python
def prepare(history, reminder):
    history = [m for m in history if m != reminder]  # strips earlier reminders
    return history + [reminder]
```

**Commit 1 stops stripping reminders that were already sent.** Approved. Removing an old reminder rewrites `messages`, which breaks every thinking block after that point. A fix that removes an edit to the history is safe to propose without an eval, and a safety fix never waits for one. The count of dropped thinking blocks is itself a measurement of the result.

**Commit 2 sends reminders less often and moves a file out of `system`.** This needs an eval. Most preserved-thinking fixes change how history is carried and leave what the model is told alone. Three kinds do not preserve behavior: replacing a compaction scheme, choosing to drop thinking at a boundary, and changing what Claude is told or trusts. Both parts of this commit belong to the third kind. Please split it out so that commit 1 can proceed, and state prominently in the report that no eval exists.

**Coverage.** Reminder injection is one of several paths that can alter `system`, `tools` or `messages` between requests. Please also check the request builder, compaction and truncation, media handling, resuming a conversation re-rendered from storage, restarts and deploys, plugin or MCP connections, sub-agent transcripts and model switching.